**`$client->beta->messages->raw` (Claude API PHP SDK)**

`$client->beta->messages->raw` is the beta counterpart of `$client->messages->raw` in the Claude API PHP SDK and works the same way. It returns the HTTP response, its methods take one array of camelCase keys, and `parse()` gives the normal result. The betas for the request are passed under the `'betas'` key of that array, here from a variable `$betas` that holds them.

```php
$response = $client->beta->messages->raw->create([
    'model' => 'claude-opus-5-6',
    'maxTokens' => 1024,
    'messages' => [['role' => 'user', 'content' => 'Hello']],
    'betas' => $betas,
]);
```